**Q: My understanding is that, out of the box, the decider can't set headers on unencrypted requests going through `srt-proxy`. Have I got that right?**

Yes, that is the default. `srt-proxy`, the standalone HTTP proxy in Anthropic's Sandbox Runtime, asks a separate process, the decider, about requests before forwarding them, and the decider's approval is called an allow verdict. Whether an allow verdict may set headers on a plain-HTTP request is controlled by the flag `--plaintext-header-set`.

That flag is off by default, so that a credential never travels in cleartext. Passing `--plaintext-header-set` when you start the proxy lets allow verdicts set headers on plain-HTTP requests, which removes that protection.